**Q: I've got a Client ID and Client Secret from my Zoom app. Am I right that a server-to-server setup needs one more value?**

Correct, it needs the Account ID. The `zoom-oauth` skill in the Zoom plugin for Claude (anthropics/knowledge-work-plugins) lists the prerequisites for Zoom OAuth as a Zoom app created in the Zoom Marketplace (marketplace.zoom.us) plus its Client ID and Client Secret. Server-to-Server (S2S) OAuth adds the Account ID. The skill's S2S token request shows where each value goes, with the Account ID in the URL and the two credentials in the header:

```bash
POST https://zoom.us/oauth/token?grant_type=account_credentials&account_id={ACCOUNT_ID}

Headers:
Authorization: Basic {Base64(ClientID:ClientSecret)}
```